**Q: Our site throws errors and we can't tell which ones matter. Does the Contentsquare plugin for Claude have anything for finding the worst ones, or the pages they show up on?**

It lists five tools in that area. Three of the Contentsquare plugin's tools concern top errors, each named for a different ordering: `getTopErrorsBySessionsWithErrors`, `getTopErrorsByImpactOnGoal` and `getTopErrorsByMissedOpportunity`. Two more concern pages. `getTopPagesBySessionsWithErrors` refers by name to top pages by sessions with errors, and `getTopPageGroupsByLostConversions` refers to top page groups by lost conversions. All five appear in the tool list of Contentsquare's Claude marketplace listing, which describes Contentsquare as an experience analytics platform for digital businesses and says you can ask Claude natural language questions about your analytics.